**Q: We don't want to run an OAuth token exchange just so Claude can call our service. Can our service check Claude's identity itself in Claude Tag?**

Yes, connect a gateway. In Claude Tag's federated agent access, a gateway is the alternative to an authorization server connection: your own service verifies Claude's identity token on every request.

With an authorization server, the flow differs. Claude presents the short-lived identity token to an OAuth 2.0 server you run, receives one of your access tokens, and calls your APIs with that. Choose it when you run a server that issues tokens for your APIs, and choose a gateway when your service will do the verification per request. An organization can have at most 5 registered gateways, a total that includes authorization server token endpoints.